The ANJU Singapore Property Search plugin teaches Claude how to turn a home-hunting request into a search on ANJU (anjuspace.com). Claude is taught to set ANJU's search filters from what the user asks for, and to use a plain-words search only when the filters can't express the request. It is also taught to show the user how ANJU read the request.